**Opus Growth: what the plugin covers**

Opus Growth is a plugin in the Claude marketplace for running paid advertising through conversation. A user chats with AI to manage nine ad platforms: Google Ads, Meta Ads, Microsoft Advertising, TikTok Ads, LinkedIn Ads, ChatGPT Ads, Apple Ads, Snapchat Ads and Reddit Ads.

The plugin's listing says that its answers come from the user's own data. That data spans all nine ad platforms, where Meta Ads means Facebook and Instagram and Microsoft Advertising is also known as Bing Ads. It extends to seven services that are not ad platforms: Google Analytics 4 (GA4), Google Search Console, Google Tag Manager, Google Business Profile, Google Merchant Center, YouTube and WordPress.

Search visibility is a separate capability. According to the listing, Opus Growth shows where a user stands both on Google and in AI answers, using three measures: the user's Google rank, the search volume of keywords, and whether ChatGPT cites the user.

Opus Growth also hosts websites through a service called AI Server. This hosting belongs to Opus Growth and is not a third-party host: Opus Growth operates the servers and the DNS itself. A business using the plugin can therefore ask about its ad accounts, its analytics, its standing in search and its AI Server site within the same product.